`File.binwrite(path, client.files.download(file_id).read)` saves a file that Claude generated, reading from the inside out: `client.files.download` fetches it from the Claude Files API by ID, `.read` takes the contents, and `File.binwrite` writes them to disk in binary mode. Set `path` in your own code and do not take it from the file's own name. The line needs the Anthropic Ruby SDK at 1.64.0 or later and no beta header.

```ruby
path = "results/output.bin"   # chosen by your code
File.binwrite(path, client.files.download(file_id).read)
```